**Q: I enjoy helping keep the MCP Discord civil and wondered about becoming a moderator. Does that go to some big vote among all the maintainers?**

It doesn't go to a group vote. A Community Moderator in the Model Context Protocol (MCP) project is sponsored by one Core Maintainer or one Lead Maintainer, and that same sponsor approves the appointment. You therefore need the backing of one person at that level.

The Community Moderator role covers Code of Conduct enforcement and incident handling, with moderation tools on Discord and GitHub Discussions. It requires Member status, meaning you are already an established, active contributor, and it is a parallel track that you may hold alongside any other role in the project.